Noor, a mobile app developer, set up automatic security checks on her laptop last week, and they have worked in every terminal session since. Today she starts a Claude Code cloud session for a refactor and sees no security findings at all. She assumes the code must be clean.

That assumption is unsafe. She installed the security-guidance plugin with **Install for you (user scope)**, which loads it in every new local session on that machine. A Claude Code cloud session doesn't load plugins from user settings, so her user-scope install does not apply there and did not review the refactor.

For changes she wants her own install to review, Noor works in a local session on the laptop. Plugins that an organization distributes through managed settings are a separate route from user settings.